# The CircleCI Connector for Claude

CI/CD (continuous integration and continuous delivery) is the practice of building, testing and releasing software through automated pipelines. CircleCI runs such pipelines, and the Claude marketplace carries a CircleCI connector at claude.com/marketplace/plugins/circleci. Its stated purpose is to let a user manage CI/CD pipelines, debug failed builds and optimize test suites directly from Claude, with no terminal required.

## How it is built

Behind the connector is the CircleCI MCP Server, where MCP stands for Model Context Protocol. It is a remote server, and CircleCI hosts it. The server links Claude directly to the user's CI/CD pipelines. What it exposes is the same pipeline, workflow, job and artifact data that a user would normally reach through the CircleCI CLI (command-line interface) or the dashboard. The difference lies in the interface, which is a conversation.

## What a user can ask

Two requests in the marketplace listing show the range of the connector. One is a question about state: the user asks Claude for the latest pipeline status of a project. The other is an action: the user asks Claude to roll back a deployment. Both can be done without leaving the conversation.

Configuration is covered as well. According to the listing, the server can act as a config helper, assisting with validating and troubleshooting a project's `.circleci/config.yml` setup. The connector's tool list, which names the operations available to Claude, includes one called `validate_config`.